**Can I feed the message number from Claude's thinking-block error straight into my `messages` array?**

Not for every history. The Claude API's 400 "bound to a different conversation" error, raised on models with preserved thinking such as `claude-fable-5-1`, counts a `role: "system"` message, or a second consecutive message of the same role, as part of the message before it. The position it reports can therefore be lower than the index in your array.

If your history has either pattern and you are fixing the error by hand, remove every `thinking` and `redacted_thinking` block rather than starting from the named position. The `path` of an `input_transformations` entry, the response array that lists dropped blocks, works differently: it counts every message separately.